**Claude Code printed "Switched to ... because ... is not available" on Microsoft Foundry. What happened?**

Your Microsoft Foundry resource has no deployment for the model Claude Code uses by default. When a model alias such as `opus` or `sonnet` isn't pinned, it resolves to Claude Code's built-in default for Microsoft Foundry, and your account may not have that model. Two outcomes are possible in that situation: Claude Code moves to an older model, or the request fails. You got the first one, and the notice begins with this text:

```
Switched to <fallback> because <model> is not available
```

To stop depending on the default, pin each alias. Set the matching variable, such as `ANTHROPIC_DEFAULT_OPUS_MODEL` for an Opus model, to the name of a deployment that exists in your resource.